A backend developer named Tomás has written a code review slash command for Claude Code. He wants to type it himself, and he also wants Claude to be able to run it. He wonders whether he must add a setting to allow both.

He needs no extra setting. The relevant frontmatter field, `disable-model-invocation`, defaults to false. According to the frontmatter reference in Anthropic's plugin-dev plugin, three things hold at that default. The command is available to the SlashCommand tool, Claude can invoke it programmatically, and it is still available for manual invocation. Frontmatter is the optional YAML metadata at the start of the command file, so Tomás can simply leave the field out:

```markdown
---
description: Review code for issues
---

Review this code for common issues and suggest improvements.
```

Setting the field to true would remove the programmatic route and leave only typing.